Receiving a token after a customer approves an OAuth app does not prove that the customer has a token of their own. In Linked billing, a Claude Platform beta where customers pay for in-product Claude usage through their Claude organization, one case gives the back end an `access_token` from the code exchange that must never be treated as the customer's. It arises when the sole scope approved was the deprecated `org:billing_attribution`.